**Message helper functions for tool use (Claude API)**

Message helper functions, such as `add_user_message` and `add_assistant_message` in Python, append entries to the conversation history sent to the Claude API. Versions written on the assumption that content is always plain text need updating before a tool-use conversation loop is built. With tools, a message can hold multiple blocks. An updated helper accepts three kinds of input: a string, a list of blocks, or a complete message object.